Two parts of setting up an Anthropic MCP tunnel can only be done by the user in the Claude Console: creating the tunnel and uploading the CA (certificate authority) certificate. The local commands can be run by Claude, using the tools Bash, Read, Write, Edit and AskUserQuestion. Claude is told to give a short explanation of each step, inspect what each command prints, and halt with a clear diagnosis on failure. This split of work is set out in the mcp-tunnels plugin's `/create-docker-mcp-tunnel` command.